**Troubleshooting: requesting review for sign-up from your connector**

These entries cover the review that Anthropic performs before turning on the **Continue with Claude** dialog box for a connector listing. The feature belongs to signing in with Claude (beta) on Claude Platform. "The app" is the OAuth app that your live server uses.

**I can't find the connector in the Claude Console or request its review.** Check your roles. The same account needs Admin in the Console organization and a listing-management role in the claude.ai organization that owns the listing. On Team or Enterprise plans, that means Owner or Primary owner. The claude.ai Admin role can't manage listings, and custom roles might not work.

**The request fails.** Switch to your organization's default workspace. Requests from other workspaces fail. Then click **Submit for review** under **Connectors** on the app's **Settings** tab.

**The app doesn't seem ready.** The usual conditions are a status of **Active**, **Who can link** set to **Any Claude user**, and no other open review. Publish a **Testing** app for review, and open an organization-only app to other people. An earlier connector request counts as an open review.

**I can't decide which connectors to select.** The **Submit connectors for review** dialog box takes up to 10, and their servers must use this app's client ID.

**No email arrived.** Anthropic doesn't send the result by email. Read the **Sign-up with Claude** column in the connector's row.

**The column reads Test link only after I submitted.** The connector might already be approved, because approved connectors keep that label until Anthropic turns on the dialog box. Don't submit again. Anthropic support can tell you whether it was approved.